After a plugin's MCP server starts misbehaving, a DevOps engineer adds it to the deny list on his team's bootstrap server, the HTTPS endpoint that returns each user's Claude Desktop configuration. He wants to know whether the block waits for everyone to restart.

In Claude Desktop 20.24353.0 or later, these changes start to apply before the restart:

- setting `disableEssentialTelemetry` or `disableNonessentialTelemetry` to `true`
- setting `allowedPluginMcpServers` for the first time
- removing entries from `allowedPluginMcpServers` without adding any
- adding entries to `deniedPluginMcpServers`

The three plugin-list changes have an exception: they don't start early if a new `managedMcpServers` entry is waiting for that restart. The engineer therefore holds back an unrelated managed server he had planned to add.

Claude Desktop still asks users to restart, because running work can keep its access to servers until then. He asks the team to accept the prompt.